**Calendar mixes social posts and emails. How does canva-creator know which rows get designs?**

In the good example from the gotchas file of canva-creator, a skill in Anthropic's small-business plugin, the content calendar carries a Path column that tags every row. A calendar of six social rows and two email rows looks like this:

```
Stage 1: Calendar built with Path column.
  - 6 rows tagged Canva (social)
  - 2 rows tagged Text-only (no Canva)
```

Only rows tagged "Canva (social)" get designs, so exactly six Canva designs are generated in that example. The two email rows, tagged "Text-only (no Canva)", are not passed to any Canva endpoint. The bad example generates six social designs plus two email designs, and the email designs ship with placeholder service tiles.